Staff at a consulting firm hear that a security agent will soon run inside Claude Cowork on their laptops. Helene, who is writing the announcement, gets the same question repeatedly: can it read what people type to Claude, and who ends up with that information?

An endpoint detection and response (EDR) sensor running in the local Claude Cowork virtual machine (VM) can see activity and content inside the VM. That can include prompts, files, and Claude's responses. The sensor sends data to the EDR vendor that the firm chose.

Anthropic doesn't receive that data and doesn't control it, and the vendor does not handle it on Anthropic's behalf. Helene can state those points in her announcement and take questions about the collected data to the firm's EDR vendor. The integration is in beta for Team and Enterprise plans on Claude Desktop.